Reviewing a Claude for Government export, budget officer Femi finds one organization with thousands of requests and a blank spending amount. Before flagging a bug, he should read the `spend_covers` column.

Every CSV file from the tenant admin portal's **Analytics** page (in beta), except **This table**, has `spend_covers`. It tells which requests `estimated_spend_usd_before_discounts` covers:

* `all_requests`: every request on the line.
* `self_managed_only`: only requests on self-managed tiers, excluding those counted in `anthropic_managed_tier_requests`.
* `none_all_anthropic_managed`: none, since all requests ran on Anthropic-managed tiers, and the amount is empty.
* `no_usage`: the line has no requests.

Femi's line reads `none_all_anthropic_managed`, which explains the blank: estimated spend covers only self-managed tiers.